**Kiwi.com connector: supported searches**

The Kiwi.com connector, which adds flight search to Claude, handles both one-way and round-trip searches, according to its listing in the Claude marketplace. Dates can be flexible, and a search can cover multiple passengers. For cabin class, the listing states that the connector supports all of them.